**Model support and platform status for Claude extended thinking**

Whether a request can use extended thinking depends on two separate lists, one of models and one of platforms. Extended thinking is requested with `thinking.type` set to `enabled`, and it fixes a thinking budget through `budget_tokens`.

The platform list is broad. The feature is stable on the Claude API, Claude Platform on AWS, Amazon Bedrock, Amazon Bedrock (bedrock-runtime), Claude Models on Google Cloud (Google managed), Claude Models on Google Cloud (Anthropic managed) and Microsoft Foundry.

The model list holds five entries:

- `claude-mythos-preview`
- `claude-opus-4-6`
- `claude-opus-4-5-20251101`
- `claude-sonnet-4-6`
- `claude-haiku-4-5-20251001`

Stable status on a platform sits alongside deprecation. Extended thinking is a deprecated setting for earlier Claude models, and its purpose is to supply a fixed budget where adaptive thinking isn't available.

When a request names a model that has no extended thinking and still sends `enabled`, it is refused with a 400 `invalid_request_error` that reads:

```text
"thinking.type.enabled" is not supported for this model. Use "thinking.type.adaptive" and "output_config.effort" to control thinking behavior.
```

The cause is the model, so adjusting the size of `budget_tokens` doesn't address it. The remedy is a migration: requests that set `budget_tokens` move to adaptive thinking, with `thinking.type` set to `adaptive`, and thinking behavior is then controlled with `output_config.effort`.